**Q: Writing a thin HTTP client for Claude Managed Agents. One beta header for everything, or per endpoint?**

Per endpoint. Memory stores, the beta feature that gives agents memory across sessions, have their own header: calls to memory store endpoints use `agent-memory-2026-07-22`. Session endpoints use `managed-agents-2026-04-01`, and that includes creating a session with a memory store attached, since attaching happens on a session endpoint.

Choose one header per memory store request; sending both on such a call returns a `400` error.

Add a branch for Amazon Bedrock. There, memory store requests carry `managed-agents-2026-04-01`, the same header as sessions, and `agent-memory-2026-07-22` must not be sent.